When a setting on a Claude Tag Slack channel takes its value from the organization's Slack defaults, the channel's `sources` object has no ID to point to, because those defaults are not given an identifier. The beta Claude Tag API therefore reports the origin with a bare object holding nothing but `"type": "slack_default"`. Its schema name is `BetaClaudeTagSlackDefaultSettingSource`, and code that reads it should not look for a `slack_channel_id` or `slack_workspace_id` field.